Configure Memory is a plugin listed in the Claude marketplace on claude.com. Its listing describes it as "portable memory you own, across your AI assistants." The idea is a single memory, called Configure, that goes with the user between AI assistants. The plugin connects Claude to that memory, which is kept as the user's Configure profile.